**Q: Some of my teammates log in to Claude Code with claude.ai and some with Console accounts. Can I make that consistent?**

Set `forceLoginMethod`, which restricts the kind of account people log in with. It takes one of three strings:

- `"claudeai"` for claude.ai sign-in
- `"console"` for Claude Console sign-in
- `"gateway"` to send people to a cloud gateway instead of a first-party login

```json
{
  "forceLoginMethod": "claudeai"
}
```

With the key unset, which is the default, developers pick their own method. You can place it in any settings file (user, project, local, or managed), but Claude Code honors `"gateway"` only from the same sources it reads `forceLoginGatewayUrl` from. The terminal's interactive login screen can pre-select the method without enforcing it.